A business that resells Claude API access to developers, for instance through a gateway, sends those developers' requests under its own organization. So does a business whose app users chat with a support bot built on Claude. The developers and the app users are both end customers, and the feature that lets Anthropic distinguish each one's traffic from the rest is user profiles.